To read a list of skills into a Terraform configuration, use the Anthropic Terraform provider (`anthropics/anthropic`) and its data source for skills, `anthropic_beta_skills`. The skills come back as a list of objects in an attribute called `items`, which the configuration can read but cannot set. Because the provider is still in public beta, later releases may include breaking changes, and a configuration that depends on this data source may need to be updated.

```hcl
data "anthropic_beta_skills" "listing" {}
```